Restoring the earlier Claude for M365 store on Windows, after a Microsoft 365 update opens the add-in on empty storage, brings back only the add-in's IndexedDB databases: chat history, uploaded skills, and its other databases. Settings are not part of the restore, because the add-in keeps them in local storage. That covers the Instructions text and, in Outlook, the Writing style text. Settings entered since the update remain, and the user types earlier ones in again, from a copy if they kept one.